Before narrowing down or explaining a bug, a debugging session under Anthropic's Engineering plugin first settles what should happen compared with what actually happens, the exact reproduction steps, and the scope of the problem, meaning when it began and whom it affects. This opening work in the `/debug` skill, from the knowledge-work-plugins repository, is Step 1 and carries the name Reproduce.